**Three credential error codes that don't use `400` (Claude Tag API)**

`credential_already_exists`, `credential_host_in_use` and `create_outcome_unknown` are the exceptions among the credential errors of the Claude Tag API, a beta available only to Claude Enterprise organizations. Credential errors answer a request to change a Bundle's credentials. The first two codes arrive with status `409`, and `create_outcome_unknown` arrives with status `503`. Each remaining credential code, for example `credential_read_only`, `credential_auth_required` or `credential_host_restricted`, has status `400`. The response carries the code in `error.details.error_code`.